**`AGENTS.md` and `CLAUDE.md`: scope and off switch**

`AGENTS.md` and `CLAUDE.md` are files that a Claude Managed Agents (beta) cloud environment can load as instructions when the agent opens a file with the `read` tool. Loading covers the directory holding that file and every parent directory, stopping at the sandbox's working directory. No setting disables the behavior apart from disabling `read` itself. For that reason, a repository, package or archive counts as untrusted input if anyone outside your team is able to write to it.